# What Create Workspace Returns

A successful call to the Claude API's Create Workspace endpoint, `POST /v1/organizations/workspaces`, answers with a `BetaWorkspace` object describing the Workspace that was just made. The object announces its kind through `type`, which is always `"workspace"`. Three more fields identify it: `id` is the Workspace's ID, `name` is its name, and `display_color` is the hex color code that represents it in the Anthropic Console.

Two fields record its life span, both as RFC 3339 datetime strings. `created_at` tells when the Workspace was created. `archived_at` tells when it was archived and is `null` for any Workspace that is not archived.

Geography is grouped under `data_residency`, an object with three members. `workspace_geo` is the region where workspace data is stored; its value is `"us"`, and it is immutable after creation. `allowed_inference_geos` lists the permitted inference geos as an array drawn from `"global"` and `"us"`, or holds the string `"unrestricted"`, which allows all of them. `default_inference_geo`, either `"global"` or `"us"`, is the geo applied when a request leaves the parameter out.

The `tags` field carries user-defined labels as a map of string keys to string values. Keys may not begin with `anthropic`.

A Workspace can also have a user profile attached. `user_profile_id` holds that profile's ID, or null when there is none. The attachment has consequences for traffic: every inference request sent through a Workspace that has a user profile must name that profile.

An abbreviated response, with placeholders for generated values:

```json
{
  "type": "workspace",
  "id": "<workspace id>",
  "name": "Search team",
  "archived_at": null,
  "data_residency": {
    "allowed_inference_geos": "unrestricted",
    "default_inference_geo": "global",
    "workspace_geo": "us"
  },
  "tags": {"team": "search"},
  "user_profile_id": null
}
```